A sixty-second timer is how a genealogy site's Ruby job decides that its family-history agent is done. Short tasks wait needlessly, and long ones get cut off.

The event stream of a Claude Managed Agents session already signals when to leave the loop. There are two exits: a `:"session.status_terminated"` event, or a `:"session.status_idle"` event whose `stop_reason.type` is something other than `:requires_action`.

```ruby
stream = client.beta.sessions.events.stream_events(session.id)
# send the user.message here
stream.each do |event|
  case event.type
  in :"session.status_idle"
    break unless event.stop_reason.type == :requires_action
  in :"session.status_terminated"
    break
  else
    # keep reading
  end
end
```

The exception for `:requires_action` exists because that stop reason means the session is waiting on the client, for example for a tool confirmation. A `session.error` event is no exit either, since work can stay open. All these values are Symbols in the Ruby SDK.